Entries named `web_search` and `web_fetch`, inside the `configs` array (`Configs` in C# and Go) of the agent toolset, are where web access is restricted or tuned in Claude Managed Agents (beta). They take `allowed_domains`, `blocked_domains`, `max_content_tokens` and `user_location`, the same fields as in the Messages API. You set the values a single time rather than on each request. Three Messages API fields cannot be set there: `max_uses`, `citations` and `cache_control`.